Reading skills on Claude Models on Google Cloud (Anthropic managed) is allowed for `roles/claude.viewer`, `roles/claude.user` and `roles/claude.admin` alike. Listing the skills with `GET /v1/skills` uses the IAM permission `skills.list`. Reads inside one skill use a different permission. That group consists of the skill itself (`GET /v1/skills/{skill_id}`), its versions (`GET /v1/skills/{skill_id}/versions`), one version (`GET /v1/skills/{skill_id}/versions/{version}`) and that version's content (`GET /v1/skills/{skill_id}/versions/{version}/content`), all authorized by `skills.get`.